**Q: I customized a plugin, typed in a few answers myself, and Claude ended by mentioning Slack and Teams. I'm guessing that's because I had no company sources hooked up?**

Your guess matches the rule. The cowork-plugin-customizer skill in Anthropic's knowledge-work-plugins repository tells Claude to add this note when two conditions both hold: no knowledge MCPs (company-internal sources such as chat, documents or email) were available in Phase 1, and the user had to answer at least one question manually. The note goes at the end of the summary and reads: "By the way, connecting sources like Slack or Microsoft Teams would let me find answers automatically next time you customize a plugin."